In one of Claude Code's permission modes, an action that would normally trigger an approval prompt is denied automatically instead. Claude can still use tools that were approved in advance, and it can still do what Manual mode, the ask-first mode, permits without approval, for example reading files within the working directories. This mode is named Don't ask.